`/v1/organizations/federation_rules/{rule_id}` is the Claude Admin API path for one Workload Identity Federation (WIF) federation rule, the `fdrl_...` resource that binds an issuer to a service account. A `GET` request reads the rule, and a `POST` request updates it. Both authenticate with an `org:admin` OAuth bearer token.

```
GET  /v1/organizations/federation_rules/{rule_id}
POST /v1/organizations/federation_rules/{rule_id}
```